Workload Identity Federation tokens authenticate Claude requests without an API key, so the Usage and Cost Analytics API (beta) records `api_key_id: null` for them. The usage is still attributed: its `actor`, the dimension for who a request is credited to, is the service account that the token acts as. Other keyless requests also have a `null` `api_key_id`, including those made from the Claude Console.